Engineers at a manufacturing firm complain that decades-old Office spec sheets are refused when uploaded to Claude, though nobody ever classified them. The firm's AI security server, connected through Inference hooks on Claude Enterprise, denies one particular answer in the beta file checks.

That answer is `unreadable` in `sensitivity_labels.type`, a field of the file frame sent for each covered upload. It means the file can hold a Microsoft Purview sensitivity label but Anthropic couldn't read one. Denying it blocks old Office files with no label. It also blocks encrypted newer Office files and PDFs needing a password or key when they have no readable label, plus files with other `unreadable` reasons, such as damage.

Flipping the rule to allow opens a gap, because a person can produce `unreadable` on purpose, for example by encrypting the file. The firm has to weigh both costs, and its rule must state a verdict.